Felipe's nightly job compares the day it asked for with the day stamped on each returned row, and the check fails every time even though the data is right. The two values use different formats.

With the Claude API's Claude Code Usage Report (`GET /v1/organizations/usage_report/claude_code`, returning `BetaClaudeCodeUsageReport`), the request names the day through the `starting_at` query parameter, a plain UTC date in YYYY-MM-DD form such as `starting_at=2025-08-08`. Each record in the response reports its day in `date`, an RFC 3339 timestamp at midnight UTC:

```json
"date": "2025-08-08T00:00:00Z"
```

The timestamp identifies the UTC day that the metrics cover. Felipe parses it and compares only the UTC date part with what he sent. He also avoids passing the full timestamp back as `starting_at`, because that parameter must match the pattern `^\d{4}-\d{2}-\d{2}$`.